To choose the right pattern for a Claude skill, Anthropic advises working out which framing fits the use case, since most skills lean toward one of two. Picture a visit to Home Depot: someone who says "I need to fix a kitchen cabinet" gets directed to suitable tools, while someone holding a new drill asks how to apply it to their particular job. "The Complete Guide to Building Skills for Claude" calls the first framing problem-first and the second tool-first.